A company that builds its product on Claude and wants to offer its customers zero data retention (ZDR) gained a way to do so on December 17, 2026. According to Anthropic's Claude changelog entry of that date, such companies could begin offering ZDR to their eligible customers through a beta available the same day. The name of the offering is zero data retention with Enterprise Frontier Safeguards, abbreviated EFS.